**`clear_tool_uses` and `clear_thinking` with an advisor**

`clear_tool_uses` and `clear_thinking` are context editing options on the Claude API, and both carry caveats when the beta advisor tool (`advisor_20260301`) is present. `clear_tool_uses` is not fully compatible with advisor tool blocks. `clear_thinking` with any `keep` value other than `"all"` shifts the transcript quoted to the advisor model each turn, which causes misses in the advisor-side prompt cache. Those misses raise cost, while the quality of the advice stays the same. Setting `keep: "all"` preserves advisor cache stability.